**Where do I say which tools my Managed Agent can use? I'm calling the API with cURL.**

You declare them on the agent when you create it. In Claude Managed Agents (beta header `managed-agents-2026-04-01`), `tools` is a top-level array in the JSON body of `POST https://api.anthropic.com/v1/agents`, at the same level as `name` and `model`:

```json
{
  "name": "Restricted Agent",
  "model": "claude-opus-5-6",
  "tools": [
    { "type": "agent_toolset_20260401" }
  ]
}
```

Create the agent first, because a session needs an agent that already exists and refers to it by ID. A session can override `tools` for that one session through the `agent_with_overrides` form of its `agent` field, but the agent's own tool configuration comes from this request.